To spot value opportunities, a portfolio dashboard can plot year-to-date returns against forward P/E ratios in a scatter plot, and to show what each position added to total portfolio return it can use a waterfall chart. Add a summary of weighted returns per period with performance versus benchmark, a card for each position (total return, consensus rating, forward P/E, recent earnings surprise) and drill-down into every holding. That is the interactive artifact that a user asks Claude to create in the final phase of Claude Academy's portfolio performance review workflow.